**One full Read or an Edit: two ways past a Write warning in Claude Code**

Claude Code's file tools include Read, Write and Edit. When Claude Code warns that a Write could lose something, you can have Claude take in the entire file through a single Read call. Alternatively, direct Claude to make the change with Edit. The warning is recognizable by the words `in one call, so a Write could lose` within the error message.